A product lead at a retail chain has been asked to find a large, diversified company that already relies on AI for its software work, because her board doubts that such tools suit anyone but small startups. Anthropic's customer case study on Rakuten gives her an example at scale. Rakuten is a Japanese technology company with over 70 businesses, spanning e-commerce, travel, fintech, digital content and communications. It has thousands of developers serving millions of customers. According to the case study, Rakuten uses Claude Code to automate coding tasks and shorten time to market, meaning the time it takes to get a new feature to customers. The case study lists Rakuten as a large ecommerce company in the Asia Pacific region.